`cache_read_tokens` and `cache_creation_tokens` on the Office agent `agent.stream` span (one span per API call to Claude) report tokens served from and written to the prompt cache. The add-in requests prompt caching unconditionally, but these values come from the provider's API response and are omitted when it lacks them. Prompt caching is available for Claude Platform. At the time Anthropic described this behavior, Amazon Bedrock and Google Vertex AI did not yet return the fields through the add-in's client. Once a provider supports them, they begin appearing at your custom OpenTelemetry collector automatically.